Each time a podcast producer clicks Refresh in the studio's admin panel, the Python backend has to report how the show notes job was graded. The backend keeps no stream open between clicks. The job is an outcome in Claude Managed Agents (beta), meaning that the agent iterates on a deliverable while a separate grader scores it against a rubric.

Polling the session answers the question. With the Python SDK, the backend retrieves the session and loops over `outcome_evaluations`:

```python
session = client.beta.sessions.retrieve(session.id)
for ev in session.outcome_evaluations:
    print(f"{ev.outcome_id}: {ev.result}")  # outc_01a...: satisfied
```

Each entry pairs an `outcome_id` with its `result`, so the loop prints lines such as `outc_01a...: satisfied`. The SDK sets the `managed-agents-2026-04-01` beta header automatically on `client.beta.sessions.*` calls, so the `retrieve` call needs no extra header.